When work has to leave Claude, the available format follows the type of work. For Google Docs or a .docx file, the starting point is a doc. For .html, it is a design, which can go out as .pptx or .pdf too; a deck offers those same two formats. Docs, designs and decks are made on paid plans. Whatever the type, copying or downloading straight from the window where the work is displayed is another route. These are the export options for Claude artifacts.